A research group's lab manager, Kwame, notices that his colleagues live in their team chat and will not run a notebook to analyze their data files. He wants them to drop a file into the chat, get a report back, and ask follow-up questions in the same place.

The Claude Managed Agents cookbook `slack_data_bot.ipynb` builds this. It takes the analyst agent from `data_analyst_agent.ipynb`, which turns a CSV into a narrative HTML report using pandas and plotly, and wraps it in a Slack bot. A user mentions the bot with a CSV and gets the report in-thread. Replies in that thread continue the same session. Because Managed Agents sessions persist files, tool state and conversation across turns, a colleague's follow-up goes to a session that already holds the earlier work instead of starting a fresh one.